"Read both, total from one" is the instruction that the connector-neutrality rule in Anthropic's small-business plugin gives skills when two vendors from one category are connected, such as two ledgers. Each connector supplies what it uniquely holds. A figure that must come from a single place, like a cash balance, a revenue total or an AR (accounts receivable) figure, is taken from the connector the owner names as source of record for that run, and the output states which one. Adding the same figure across both connectors is forbidden because it double-counts.